**What an author agrees to by submitting a connector**

Keeping a connector secure and functional, answering security issues promptly, and supplying descriptions and documentation that are accurate are obligations an author accepts by submitting an MCP server to Claude's Connectors Directory. They come on top of two published documents that apply to all servers in the directory. Those documents are the Anthropic Software Directory Terms and the Anthropic Software Directory Policy.